The Google Compute Engine MCP server on the Claude marketplace ends its tool list with three entries. `get_zone_operation` comes first, followed by two reservation tools, `get_reservation_basic_info` and `get_reservation_details`. The listing presents them as names only, so it does not spell out what separates a reservation's basic info from its details.